Describing what one member of a Claude Console organization is assigned takes two kinds of entry. One entry applies at the level of the organization, and a member has only one of these, for example developer or admin. It is the organization role. The remaining entries come one per workspace that the member can use, so access to a second workspace brings a second entry. Each of those is a workspace role.